Pairing a Slack workspace for Claude Tag, opening the Activity page or memory files, and setting spend limits on the Usage page are all an Owner's jobs. Managing access bundles is an Owner's job as well, though Enterprise organizations can share that one with a member who holds the `Claude Tag Admin` permission through a custom role. Someone who tries these tasks with only the Claude organization's built-in Admin role can't do any of them.